A documentary producer's counsel finds clips from the film inside a critic's review video and needs a structured way to think about whether the borrowing might be lawful.

The fair-use gate in the takedown skill, part of the ip-legal plugin in Anthropic's claude-for-legal repository, runs before any DMCA notice is drafted and walks through four factors:

1. **Purpose and character:** is the use commercial, transformative, or criticism, comment, news reporting, teaching, scholarship or research?
2. **Nature of the copyrighted work:** is it factual or creative, published or not?
3. **Amount and substantiality:** how much is used, and is it the heart of the work?
4. **Effect on the market:** does the use substitute for the original or harm a derivative market?

Claude asks for his read on each factor, then for an overall conclusion of unlikely, debatable or likely.